**Idempotency key for an Inference hooks server?**

*Terse version: I'm building the AI security server for our Claude Enterprise org's Inference hooks. What do I dedupe on? A hash of the body?*

You don't need a hash. Deduplicate on the `webhook-id` request header. Anthropic makes it unique for each delivery, and it has the same value as `request_id` in the request body. It stays stable in the one case where a delivery is sent again: when the connection attempt fails, Anthropic retries exactly once, after 100ms, with the same `webhook-id` and the same signature. Two requests carrying one `webhook-id` are therefore one delivery. After your server has responded, that exchange is never retried. Inference hooks are available only to Claude Enterprise organizations.